Despite its name, `max_iterations_reached` is not a guarantee that the agent has finished working. This `result` value on `span.outcome_evaluation_end` in Claude Managed Agents (beta) relates to the `max_iterations` limit of an outcome (default 3, max 20), a task that a grader scores against a rubric. After it, no further grader cycles run. The agent may still perform one final revision, and only then does the session go `idle`. Any changes made in that revision are not scored by another grading pass.